A memory version (`memver_...`) records one mutation of one memory, the text file inside a Claude Managed Agents memory store (public beta). It is an immutable snapshot, and its `operation` says what happened: `created`, `modified` or `deleted`. Because every mutation produces a version, the versions form an audit trail for the file. They also support point-in-time rollback and the redaction of past content.